**The 1-hour prompt cache and latency after a pause**

The 1-hour setting is the longer prompt cache duration on the Claude API, and it matters for response speed as well as cost. Anthropic inserted pauses before turns in a 20-issue triage job on the Messages API. On Claude Sonnet 5 and Claude Opus 5, the turn after a pause kept its warm-cache latency, meaning the latency of a request that reads from the cache, when the 1-hour setting was in use.